Checking that tracing works for `@anthropic-ai/sdk` in TypeScript can be as simple as reading spans in the terminal. The setup nests three layers: an exporter that writes each span to the console, a span processor that holds the exporter, and a provider that holds the processor and is registered globally before any traced call. In `@opentelemetry/sdk-trace` these are, from the inside out, `ConsoleSpanExporter`, `SimpleSpanProcessor` and `TracerProvider`.

```typescript
const exporter = new ConsoleSpanExporter();
const provider = new TracerProvider({
  spanProcessors: [new SimpleSpanProcessor({ exporter })],
});
trace.setGlobalTracerProvider(provider); // trace: from @opentelemetry/api
```